An IT administrator at a logistics firm, Henrike looks after a fleet of Windows laptops and places the managed settings for Claude Code on each of them. Her deployment script writes to a folder under ProgramData, and she wants to know whether that location is still the right one.

Claude Code 2.0.58 changed the preference. On Windows, managed settings now prefer this folder if it exists:

```
C:\Program Files\ClaudeCode
```

The 2.0.58 notes also warned that support for the older location, `C:\ProgramData\ClaudeCode`, would be removed in a future version. The preference for the Program Files folder applies only when that folder exists, so Henrike's script needs to create `C:\Program Files\ClaudeCode` and put the managed settings there in place of the ProgramData path.